Listing compartment IDs under `StringEquals` restricts encryption and decryption with a customer-managed encryption key (CMEK) on Claude Platform on AWS to chosen workspaces. Covering all calls, `kms:DescribeKey` among them, takes a different edit, after which `StringEquals` can be kept or dropped. In each of the two KMS key policy statements for `aws-external-anthropic.amazonaws.com`, swap the wildcard value `arn:aws:aws-external-anthropic:*:<AWS_ACCOUNT_ID>:workspace/*` for a JSON array holding the full ARN of each allowed workspace. The key that takes this array is `aws:SourceArn`.